**Joining late outputs**

Joining is how an application using async tools on the Claude API handles several pending outputs for one call. Each `user` message may hold only one result per call, so the outputs go into a single `tool_result` block. That block takes the `status` of the newest output, and text outputs are separated by a line break. One combination is off limits: a late output, meaning one produced after the call was first answered, must never be joined to the call's first running result (the block with `"status": "running"` that made the call async).